For a job like filling in forms, a team can let Claude produce the code during each task, or it can write the program once and hand it over. The second route makes the operation deterministic, and it is far more efficient because tokens are consumed only by what the program outputs. On Claude Platform the way to hand it over is to bundle an executable script, such as `fill_form.py` or `validate.py`, inside an Agent Skill, where Claude runs it with bash.